The Hookify plugin for Claude has commands for inspecting and managing its rules, the markdown-defined guardrails that warn about or block unwanted behaviors. `/hookify:list` shows the active rules. `/hookify:configure` provides interactive management, in which rules are enabled or disabled. The plugin also includes a `/help` command, described in its marketplace listing as "Get help with the hookify plugin".